**Receiving Zoom media versus acting in the meeting**

Audio, video, text, share and chat delivered via WebSocket, with no control over recording and no way to interact, is the capability set that the Zoom plugin's Meeting SDK Bot (Linux) guide gives for the read-only RTMS bot. Sending chat or reactions and controlling local, cloud or raw recording, along with SDK access to raw audio, video and share, belong to the other option in the guide's comparison, the Meeting SDK bot.